Claude Platform on AWS serves the Retrieve Message Batch results endpoint at `aws-external-anthropic.$AWS_REGION.api.aws`. The request is signed with AWS SigV4, using curl's `--aws-sigv4` option and an AWS access key pair passed through `--user`. It also sends the session token in `x-amz-security-token` and the workspace ID in `anthropic-workspace-id`.

```bash
curl https://aws-external-anthropic.$AWS_REGION.api.aws/v1/messages/batches/$MESSAGE_BATCH_ID/results \
    -H 'anthropic-version: 2026-10-21' \
    --aws-sigv4 "aws:amz:$AWS_REGION:aws-external-anthropic" \
    --user "$AWS_ACCESS_KEY_ID:$AWS_SECRET_ACCESS_KEY" \
    -H "x-amz-security-token: $AWS_SESSION_TOKEN" \
    -H "anthropic-workspace-id: $ANTHROPIC_AWS_WORKSPACE_ID"
```